`ca.key` is the key file of the certificate authority (CA) in the "Your own CA" option for a Claude Enterprise MCP tunnel. Once the `tunnel-ca` Kubernetes Secret has been created from it, secure the file. For a new CA, move `ca.key` from the directory where you created it to your secrets manager. For a reused CA, delete your working copy.